**Sync automatically** is a per-marketplace setting for plugins in a Claude Team or Enterprise organization. With it on, a sync begins whenever someone pushes to the default branch of the marketplace's repository. It depends on a webhook on that repository. To find it, go to **Marketplaces** in **Organization settings**, select the marketplace, and look in the **Sync** section of its page. The trigger is the push itself, since Claude doesn't sync marketplaces on a schedule.